# Incident write-up: a fix for early stopping broke resumed Claude Fable 5.2 sessions

**Background.** A team runs thousands of small repository cleanup jobs through the Claude API with Claude Fable 5.2. They chose `low` effort, the lowest level of the setting that controls how much the model thinks and how many tokens it uses. The choice was sound: `low` fits well-specified, high-volume work, and on coding evaluations Claude Fable 5.2 does better at `low` than past models. In Anthropic's testing it came close to Claude Fable 5.1's scores at higher effort.

**First problem.** Some jobs ended with steps undone. Claude Fable 5.2 stops early more readily at lower effort, and agentic work at `low` or `medium` should carry system prompt text about finishing. The team added a block that began:

```text
# Finishing work
Please avoid stopping while you still owe work the user asked for. Be persistent and do not stop unless needed.
```

**Second problem.** The new `system` value went out to every job, including stored conversations waiting to resume, and resumed jobs began returning 400 errors. On Claude Fable 5.2, a request that fails the prefix check gets a 400, and a stored conversation can fail that check when it resumes after a change to `system`, `tools`, or an earlier message.

**Resolution.**

- New conversations received the updated system prompt.
- Stored conversations kept their original `system` value, and the finishing instruction went into the newest turn. Appending a system message to the conversation would also have served, on condition that mid-conversation system messages are available.
- Edits to tool descriptions and to the notes and rules that agents carry now ship to new conversations only.